Two effects show up when heavy reasoning meets prompt caching on the Claude API. One concerns expiry: if Claude thinks for long enough, the task can outlast the 5-minute cache, and the fix is the 1-hour cache duration. The other concerns token counts: a request that hits the cache may include input tokens for reasoning that is never shown a second time. Those tokens come from cached thinking blocks being read.